**Why an open Slack thread still gives the old answer**

Testing a revised answer in a conversation that began before the change can mislead you, since Claude Tag threads hold on to the instructions and skills that were in place when they started. Start a new thread to verify the revision. The change itself is made at the home of the team's runbook of standing answers, which is one of three places: the document, the saved **Channel instructions** field, or the channel's skills repository through a merged pull request.